The `console.url` setting supplies the console link in risk detection emails from a self-hosted Claude Managed Agents server. If emails arrive with no link to the console, set it and apply the change. The value needs to be an `https` address with only the scheme, host, and port. Otherwise the server log shows `console.url is not an https URL` or `console.url carries a path`.